# The Claude Code Managed Settings API: mode, groups and default

Anthropic's Claude platform offers a beta organization API for Claude Code managed settings. Its endpoints sit under `/v1/organizations/claude_code/managed_settings`, and together they manage four things: the organization's managed settings mode, the RBAC Group order, the settings of individual RBAC Groups, and the default settings.

The mode and the order share one resource, called the configuration. A `GET` request reads both values. A `POST` request to the same path changes the mode, the RBAC Group order, or both, and it does so in one atomic write.

```http
GET  /v1/organizations/claude_code/managed_settings/configuration
POST /v1/organizations/claude_code/managed_settings/configuration
```

A second resource is the collection of RBAC Groups that have Claude Code managed settings. Listing it returns those groups with the highest precedence first.

```http
GET /v1/organizations/claude_code/managed_settings/rbac_groups
```

The third resource covers members whom the group order leaves out. When the organization is in `rbac_groups` mode, a member who belongs to no RBAC Group in `rbac_group_order` receives the default Claude Code managed settings. Both conditions are part of the definition: the mode is `rbac_groups`, and none of the member's groups appears in the order. The default has its own path.

```http
GET  /v1/organizations/claude_code/managed_settings/rbac_group_default
POST /v1/organizations/claude_code/managed_settings/rbac_group_default
```

Here `GET` retrieves the default settings. `POST` serves three purposes, since it sets the default, replaces it, or clears it when given `null`. Clearing the default is therefore a `POST` operation.